**I removed a vault credential last week. Does a restore bring it back?**

*My backup of self-hosted Claude Managed Agents is older than that change. I assumed a deleted secret stays deleted, so there's nothing to clean up. Correct?*

That assumption doesn't hold after a restore. The restored database contains whatever secrets existed at the moment of the backup, and the server is able to use them from the time it starts. Your removed credential is therefore present again.

Go through every vault credential that you replaced or removed after taking the backup, and revoke its earlier version at the service that issued it. Handle this after the database swap and before you start the server on the restored data.